An IT administrator at an insurer is asked to let analysts and assistants use an AI agent that acts by itself on their behalf. She needs to know what to do first, and whether the security rules come before or after the account setup.

For Claude Cowork, which lets Claude access local files and complete tasks autonomously, Justin Spratt of Quantium described an order of work in a Q&A with Anthropic. A good rollout, he said, requires admins to actually set up roles for knowledge workers so that agents can act autonomously. The security side follows: "Once that mapping exists, the information security guardrails fall into place." Following his account, the administrator would begin by defining and mapping roles for the staff concerned. Spratt, whose Australian company builds AI agents for large enterprises, called identity management one of the major components Quantium was considering for Cowork.